RFC 8785 and RFC 9162 have separate jobs in the Access Transparency transparency log, the beta record of Access Transparency events that Anthropic serves through the Compliance API. RFC 8785 defines the JSON Canonicalization Scheme, which the log uses for its leaves, the entries that events become when they are appended. RFC 9162 is a different standard and supplies the Merkle tree together with the inclusion proof and consistency proof algorithms. A verifier written from scratch draws on both.